An aquarium's operations assistant starts a run each morning to draft the feeding rota. Its developer has a lazy plan for access: begin with the minimum and bolt on whatever the run turns out to need, including the vault the team set up for its supplier system.

The plan works only in part. In Claude Managed Agents (beta), a session is one run of an agent, and `sessions.update()` can change two things on a running session:

| Field | On a running session |
|---|---|
| `tools` | Can be changed with `sessions.update()` |
| `mcp_servers` | Can be changed with `sessions.update()` |
| `vault_ids` | Cannot be added; attaches at session create only |

The developer must therefore decide on vaults before the run starts and pass `vault_ids` when calling `sessions.create()`. A session that began without the supplier vault cannot gain it midway, so work that needs it belongs in a new session created with `vault_ids`.